**Does bringing over old context require a paid plan?**

A graduate student, Tunde, uses Claude on the Free plan. His previous AI assistant knows his thesis topic, his citation habits and the statistics software he works in, and he assumes that moving all this into Claude means upgrading first.

No upgrade is needed. Memory import, the built-in flow that brings memories from another AI provider into Claude, is available on the Free, Pro, Max, Ultra, Team and Enterprise plans. It is offered on the web and in Claude Desktop, so Tunde can use either one.

In Claude's new memory experience, he goes to **Settings > Your Claude** (or **Settings > Memory** in the older Settings layout) and selects "Start import." Imports are experimental and still in active development, and Claude may not always successfully incorporate the imported memories.